MCP servers and clients commonly meet without any pre-existing relationship, which leaves the client with no client ID arranged in advance. One solution is to make the client ID an HTTPS URL and to publish a JSON document with the client's metadata at that address. The Model Context Protocol (MCP) authorization specification, version 2026-07-28, adopts this registration approach under the name OAuth Client ID Metadata Documents.